A clinic director gave the wrong court name during setup and has since added a new connector. He needs to fix both without guessing where the settings live. Anthropic's claude-for-legal legal-clinic plugin keeps its configuration in a plain text file he can read and edit:

```
~/.claude/plugins/config/claude-for-legal/legal-clinic/CLAUDE.md
```

For a quick change like the court name, editing that file directly is enough. Larger changes use the cold-start-interview skill:

```
/legal-clinic:cold-start-interview --redo
/cold-start-interview --redo <section>
/legal-clinic:cold-start-interview --check-integrations
```

The first repeats the full interview, and the second re-interviews only one part. The third re-checks what is connected, which is the one he wants after adding the connector.